`GET /v1/memory_stores/{memory_store_id}` is the Claude API's beta endpoint for retrieving a memory store. A memory store belongs to Claude Managed Agents and is a named container for agent memories, scoped to a workspace. The operation is called Retrieve a Memory Store. It uses the HTTP GET method, and the placeholder at the end of the path is replaced with the ID of the store being fetched.

```
GET /v1/memory_stores/{memory_store_id}
```